**Q: I assumed that setting `disableSideloadFlags` to `true` means Claude can no longer read any plugin folder outside our workspace list. Is that so?**

It doesn't remove the access entirely. In a local Claude Desktop Code session with `disableSideloadFlags` set to `true`, Claude's Read, Grep, and Glob tools can still read install folders outside `allowedWorkspaceFolders` for two groups:

* Plugins that the device's Claude Code managed settings set to `true` under `enabledPlugins`
* Plugins that users install from marketplaces, which requires Claude Desktop 7.37095.0 or later

The second group has two exclusions. It leaves out marketplaces listed in `allowedPluginMarketplaces`, and marketplaces added from a local folder or file. Claude's Write and Edit tools are refused in these plugin folders.